A video production shop has Claude operate an editing suite, with screenshots smaller than the monitor. The developer fixed click positions by scaling them, but drags, close-ups and the reported pointer location are still off. With the beta computer toolset in the Claude Python and TypeScript SDKs, a driver (the subclass of `BetaAbstractComputerToolset20260801` that controls the desktop) must convert in both directions whenever screenshot size and display size differ, because Claude's points are screenshot pixels and the SDK passes them unchanged.

- Convert each `coordinate` and `start_coordinate` to display pixels before acting.
- Convert the position that `cursor_position` reports from display pixels back to screenshot pixels.
- Scale a `zoom` `region` by the same factor as the points.
- Leave a click or scroll with no `coordinate` alone, since it acts at the cursor and has nothing to convert.